Two conveniences arrived together for Claude API developers on January 15, 2025. A request with tools could now include the opening words of Claude's reply, written by the developer, which is called prefilling the response. Separately, setting a cache breakpoint made the API read automatically from whichever previously cached prefix was longest, an update meant to make prompt caching easier to use.